"A mirror reflecting the state of your whole business" is how one executive describes customer service data. In his view, support tickets hold invaluable insights into what is happening across a company, and support can yield insights and revenue as well as costs. The speaker, quoted in an Anthropic case study, is Chyngyz Dzhumanazarov, CEO of Kodif, which builds support agents on Claude in Amazon Bedrock.